# Tracing a mid-session change through a multiagent session

This trace follows `web_fetch` access in a Claude Managed Agents multiagent session, where a coordinator calls roster agents that run in their own threads.

**At session create**

| Participant | `allowed_domains` | `max_content_tokens` |
|---|---|---|
| Coordinator | `example.com`, `example.org` | 40000 |
| Roster agent "analyst" | `example.org` | Not set |
| Roster entry `{"type": "self"}` | Follows the coordinator | Follows the coordinator |

**First phase.** The coordinator calls the analyst. Allow-lists intersect, so the analyst reaches only `example.org`. Block-lists, had there been any, would be unioned. For `max_content_tokens`, the cap on fetched text, one value is picked in the order own, caller's, coordinator's. The analyst has none and receives 40000. The `web_search` setting `user_location` resolves by the same fallback.

**The update.** While the session is idle, the developer updates its tools so that the coordinator allows only `example.com`.

**Second phase.** From its next turn, each thread is bound by the new coordinator list.

- The `self` entry now reaches `example.com` only.
- The analyst's own list is still `example.org`, because roster lists keep their session-create definition. It no longer overlaps the coordinator's list.
- The analyst keeps its `web_fetch` tool, but every call fails with `url_not_allowed`. The tool description tells the model so.

A roster agent cannot escape this by listing more hosts, since its lists only narrow what the coordinator and any calling agents permit. Before narrowing the coordinator, check that each roster allow-list still sits inside the new one.

**Unaffected.** The session's outcome grader has no `web_search` or `web_fetch` before or after the update.